# Briefing: contribution terms for anthropics/claude-tag-plugins

**Subject.** The GitHub repository anthropics/claude-tag-plugins supplies plugins for @claude. They connect the agent to common SaaS services, and every service has a plugin of its own. The conditions below come from its CONTRIBUTING.md.

**License agreement.** No pull request is merged until its author has signed Anthropic's Contributor License Agreement (CLA). Instructions arrive as a comment from the CLA bot the first time a contributor opens a pull request.

**Route for changes.** A contributor forks the repo, branches from `main`, makes changes that follow the guidelines and opens a pull request against `main`. The description should state clearly what changed and why. Signing the CLA at the bot's prompt is the last listed step, and it applies to first-time contributors only.

**Vendor documentation.** Plugins include reference docs that catalog a vendor's API endpoints. These must be original summaries, written in the contributor's own words, of the API's shape. Verbatim copying is ruled out. According to the guidelines, vendor docs carry restrictive terms, with Atlassian, Salesforce and Snowflake among the examples, and even substantial paraphrase can be an issue.

**Conduct.** The project follows the Contributor Covenant Code of Conduct. Its enforcement contact is opensource@anthropic.com.

**Security.** For reporting security issues, contributors are directed to the repository's SECURITY.md file.